Anthropic's May 13, 2026 article "Best practices for computer and browser use with Claude" addressed simple, well-defined workflows where low latency is the highest priority. It described them as short, predictable tasks with a consistent UI and a known workflow. In its Claude Opus 4.7 recommendations, the article suggested trying Claude Sonnet 4.6 for this scenario instead. In its Claude 4.6 model recommendations, it advised disabling thinking for the same kind of task.